# Code review: an organization-wide Claude Tag audit plan

A teammate proposed this plan for a Python script built on the Claude Tag API, which is in beta for Claude Enterprise organizations:

> 1. Call List Slack Workspaces.
> 2. For each workspace, pass its `slws_` ID to List Slack Channels and read the first page.
> 3. For each channel, request its Bundles.

**Step 1.** Set `include_inherited` to `true` on List Slack Workspaces, and do the same on List Slack Channels.

**Step 2, the ID.** List Slack Channels expects Slack's own ID for the workspace. Take it from the workspace's `slack.workspace_id` field and drop the `slws_` value. Anyone porting the script should note the other spellings: `slack.workspaceId` in Java, `slack.workspaceID` in PHP, and `Slack.WorkspaceID` in C# and Go.

**Step 2, coverage.** Read all pages of each list. If the organization has connected a Slack Enterprise Grid, add a call for the channels stored under the Grid's ID.

**Step 3.** This request can't be made, because the API has no endpoint that lists the Bundles (named sets of access such as connectors and repositories) of a channel or workspace. Reverse the direction: start from each Bundle and list its targets, which are its attachments to channels and workspaces.

```python
client = anthropic.Anthropic()

targets = client.beta.organization.claude_tag.bundles.targets.list(
    "capp_011CZkZjLP1cWxj5EtMmdgbq"
)

for target in targets:
    print(f"{target.id}: {target.type}")
```

The argument is the Bundle ID. Responses are paged through `data` and `next_page`, and iterating over `targets` retrieves the additional pages automatically.